**Removing a pending invite or looking one up**

When an invitation to join an organization is still pending and should be removed, the Claude API handles it with a `DELETE` request to the invite's path, the operation named Delete Invite:

```
DELETE /v1/organizations/invites/{invite_id}
```

Looking up a single invite by ID uses `GET` on `/v1/organizations/invites/{invite_id}` instead, and that operation is called Get Invite.